**Python snippet to check thinking-off support for Claude Haiku 5.5?**

With the Anthropic Python SDK, retrieve the model from the Models API and read its capabilities:

```python
client = anthropic.Anthropic()

model = client.models.retrieve("claude-haiku-5-5")

if model.capabilities:
    types = model.capabilities.thinking.types
    print("disabled:", types.disabled.supported)
    print("between_tools:", types.between_tools.supported)
```

The `if` line confirms that `model.capabilities` is present before the code reads from it. Then `types.disabled.supported` and `types.between_tools.supported` report on the two `thinking.type` values that turn off up-front reasoning in a Messages API request. Send only a value that the model supports, because one whose `supported` is `false` gets a 400 error.